An event registration service already has a JSON schema that validates its web form. The developer reuses that file to shape Claude's replies when it parses emailed sign-ups, and the request fails with a 400 error. Sending it again changes nothing.

When the Claude API rejects a structured outputs schema with a 400 error, the schema needs editing. Two things come out: any unsupported features, and any nonstandard keyword that the error names. The error text is therefore the place to start, since it can identify the keyword to delete.

Hand editing isn't the only route for constraints. Most SDK helpers can transform a schema that uses unsupported constraints. Because that applies to most helpers and not all, the developer should confirm that the one in the service's language does so before relying on it.